Planning a conference involves venues, catering and speaker travel, and an events company has built a separate agent for each. Hand-written glue code copies messages between them and loses track of which agent asked for approval of what.

Coordination of agents, subagents and threads is built into Claude Managed Agents (beta). It is configured with the `multiagent` field on the agent object, in this shape (the `subagents` contents are elided):

```
multiagent: {
  type: "multiagent_20261001",
  subagents: {...},
  workflows: {type: "enabled"}
}
```

Alongside the field, the agent's system prompt needs a line about workflow runs, saying when to start one. A workflow run is a background run in which the agent runs many agents in phases.

Multiagent sessions use session threads and cross-posted tool confirmations, and the events company's client should handle both. To add the field to an existing agent, update it with `POST /v1/agents/{id}` rather than creating another.